**When the error names no beta value**

Developers can still see a `400` about beta flags even after Claude Code has resent the request through the LLM gateway with one `anthropic-beta` value removed. That outcome occurs when the error message identifies no value, which forces Claude Code to guess; it resends only if a value it guesses at was on the request. The gateway operator's remedy is to state the refused value explicitly, using the `Unexpected value(s)` sentence or `capability_rejected: beta_header:` followed by the value. The unnamed error in question reads simply `invalid beta flag`.